Sometimes an invitation to an organization has been created but should no longer stand, for example because it went to the wrong person. As long as that invitation is pending, the Claude API can remove it. The operation for this job is Delete Invite, which a client reaches by sending a DELETE request to `/v1/organizations/invites/{invite_id}`, with the ID of the unwanted invite filled in as the last path segment.